Pods keep coming back. A platform engineer at a podcast transcription service scales down the dispatcher during a backup restore, and it reappears before she can rename anything. Her cluster runs self-hosted Claude Managed Agents on Kubernetes, and Argo CD manages that deployment.

A tool like Argo CD with automated sync switched on can undo manual changes and restart the components that an operator has stopped. The database swap in a restore requires the dispatcher, sandbox pods and servers to stay stopped, so disable automated sync before beginning the swap.

Two conditions must both hold before sync goes back on. Everything has to be running again, and the source that the tool syncs from has to match what was actually deployed during the restore.